Hamid maintains a community SDK for the Model Context Protocol (MCP). Users report that its types drop `anyOf` from argument schemas and refuse a result schema whose root is an array. His first idea is to delete the object requirement from both.

That would be half right. The implementation guidance of MCP proposal SEP-2106 (created 2026-01-06) treats the two schemas differently:

- `inputSchema` types, which describe a tool's arguments, retain `type: "object"` and must allow any additional JSON Schema properties.
- `outputSchema` types, which describe a tool's result, lose the `type: "object"` constraint and allow any valid JSON Schema.

The reason is that tool arguments are objects, while servers may return any valid JSON. With the wider vocabulary, SEP-2106 also says implementations must not automatically dereference a `$ref` that resolves to a network URI and should bound the cost of validating compositions.